A team replacing a workspace API key with Workload Identity Federation may want the minted token to reach exactly what the key reached in that workspace. That means Files, Skills, Managed Agents with their sessions, Models, and Messages with streaming and token counting, which together are the non-administrative Claude API endpoints. The federation rule gets this access when its `oauth_scope` is `workspace:developer`.